Claude Tag, the Anthropic product that lets people tag @Claude in chat tools like Slack, was in public beta as of August 28, 2026. At that date it was available on Team and Enterprise plans, on Anthropic's first-party service. Anthropic stated this availability in its post "How Anthropic employees use Claude Tag," written by Aleksandra Todorova.